Advisor counts per executor in the Claude API's advisor tool (beta) rise in steps. The executor performs the task, and an advisor is a model it may consult.

| Executor | Supported advisors |
| --- | --- |
| Claude Fable 5.2, Mythos 5.2 | 2 |
| Claude Fable 5.1, Mythos 5.1 | 4 |
| Claude Fable 5, Mythos 5, Opus 5.6, Opus 5.5, Opus 5 | 9 |
| Claude Sonnet 5.6 | 10 |
| Claude Sonnet 5.5 | 11 |
| Claude Opus 4.8, Opus 4.7 | 13 |
| Claude Sonnet 5, Haiku 5.5 | 15 |
| Claude Opus 4.6 | 16 |
| Claude Sonnet 4.6 | 17 |